**Key present, but the agent says it is missing**

Sometimes `.env` exists in the repo root of anthropics/agent-sdk-workshop and holds a key, yet the Python agent built on the Claude Agent SDK still prints "ANTHROPIC_API_KEY is not set". Whitespace in the key is a known cause. Remove any spaces left at the end of the line and any quotation marks around the value, so that the entry reads precisely `ANTHROPIC_API_KEY=sk-ant-...` and nothing more.